Two versions of the same run are on a QA tester's screen, and they don't match: the agent's printout of the plan it wrote says one thing, and the platform's records say another. She needs to know which to put in her report. She is at the "Check what ran" step of the knowledge-wiki quickstart in anthropics/claude-quickstarts. In that step, after the build, the notebook asks the lead agent (the agent that wrote the dynamic workflow) to print that workflow again and places the reprint next to the records kept by the Managed Agents platform. The reprint is only the lead agent's account of what it wrote. The quickstart's rule for a disagreement is that the records win, so her report should follow the platform's records.